**I'm new to Cowork. Which of our tools should I hook up before asking Claude to go through engagement survey results, and is Slack a must?**

Slack is optional. For engagement survey analysis in Claude Cowork, three connectors are suggested, a connector being what lets Claude work directly with one of your systems. Gusto pulls headcount and team structure so that themes break down by org, tenure, and manager. Google Drive is the second suggestion. Slack, if you choose to connect it, lets Claude read open-ended responses that people dropped in the survey channel. Add one connector for each tool you want Claude to use. Permissions and access remain under your control.